A site reliability engineer at a food delivery company is adding a step to a deploy pipeline that confirms the service reading the organization's Claude events has working credentials. He wants the smallest call that returns real data.

Asking the Compliance API Activity Feed for a single activity does the job:

```bash
curl --fail-with-body -sS \
  "https://api.anthropic.com/v1/compliance/activities?limit=1" \
  -H "x-api-key: $ANTHROPIC_COMPLIANCE_ACCESS_KEY" \
  -H "anthropic-version: 2026-10-21"
```

The key goes in `x-api-key` and needs the `read:compliance_activities` scope, the `anthropic-version` header is `2026-10-21`, and `limit=1` caps the response at one entry. The command changes on two platforms. On Claude Models on Google Cloud (Anthropic managed) and on Claude Platform on AWS, the request uses that platform's base URL and credentials instead of a key.